Which Claude model should a project begin with, and roughly how much might a change like prompt caching or batch processing save? Both questions come up early when trimming Claude API spend, and neither should be answered from recollection. Anthropic keeps the present answers, meaning the measured expectations for each lever and the starting-model recommendation, on its Cost Optimization page. Per-model rates and multipliers are a separate matter and appear on the Pricing page.